**Scheduled tasks and local folders in Claude Cowork**

A scheduled task is work that Claude runs at a set time, such as a monthly outside counsel spend review on the 1st at 8am. When the task uses a folder on the user's computer, conditions apply: the computer must be on, it must be awake, and the Claude desktop app must be open. Meeting them lets Claude access the folder.